# `No worktree was made or entered, because this session didn't start with the repository at <path>`

Claude Code shows this message in a self-hosted environment, with `<path>` standing for the repository's location. Two fixes exist, depending on what you want. To work without a worktree, ask Claude to `cd` to the repository. To work in a worktree, ask Claude to run `git worktree add` and then `cd` to the new worktree.